**Q: On my Mac, I looked inside `~/Library/Application Support/Claude-3p/` for the logs of Claude Desktop on third-party (3P). My colleague on Windows says the logs are right inside the app data folder. Which of us is looking in the wrong place?**

You are, and your colleague is right for Windows. The location differs by platform. On macOS, Claude Desktop on 3P writes logs to a separate directory:

```
~/Library/Logs/Claude-3p/
```

On Windows and Linux, the logs are under the application-data directory, which is `%LOCALAPPDATA%\Claude-3p\` on Windows and `~/.config/Claude-3p/` on Linux. On all three platforms, these log locations are separate from those of standard Claude Desktop.